During a screen-share at a ceramics-class booking site, `terraform apply` completes and the developer's cursor heads straight for the button that checks the new Google Cloud Storage bucket. It's too soon.

The file just applied, `customer-bucket-setup-gcs.tf`, sets up customer-owned storage, the Enterprise Frontier Safeguards (beta) feature on Claude Platform that keeps a workspace's Sealed Safety Data in the customer's own bucket. Among other things, it grants Anthropic's accounts access to that bucket, and those grants need 10 minutes after the apply to take effect.

Once the 10 minutes have passed, the next move depends on how the setup is being done. In the Claude Console, the developer clicks **Test setup** and waits until it shows **Ready**. With the Admin API, the developer sends the request that activates the bucket.